Priya maintains a monorepo and keeps scrolling up through her Claude Code terminal session to find out whether the last build passed. She wants a note pinned at the point in the conversation where she checked, and she doesn't want that note to become something Claude reads.

A Claude Code mod, a plugin whose code hooks into Claude Code, can add a row for this. A row is a line the mod puts into the terminal transcript after the latest message, using `$.ui.place`. As the conversation continues, the row remains where it was added, and Claude never sees it.

```javascript
await $.ui.place({ id: 'build-status' })
```

The call needs Claude Code v2.1.314 or later. The mod then draws the row's content in a `ui.render` hook at the `Placed` render site.